# Decision guide: your GKE version and the Agent Sandbox API migration

Self-hosted Claude Managed Agents on Google Kubernetes Engine (GKE) runs its sandbox pods through the Agent Sandbox add-on. GKE's automatic upgrades swap that add-on's `v1alpha1` API for `v1beta1`, so sandboxes have to move as well. This guide applies if the cluster, or any install of the sandbox chart, still uses `v1alpha1`. A maintenance exclusion is the GKE setting that holds automatic upgrades, and the move must be finished before it ends.

**On GKE 1.35.** GKE serves `v1alpha1`. Hold upgrades with `no_minor_upgrades`, and then move to `v1beta1`.

**On a 1.36 patch earlier than 1.36.3-gke.1767000.** The API is still `v1alpha1` and the plan is the same, hold and then move. The exclusion here is `no_upgrades`, and GKE limits how long it can last.

**On a 1.36 patch from 1.36.3-gke.1767000.** Both APIs are served, and sandboxes that haven't moved can break. Set `no_minor_upgrades` and move immediately.

**On 1.37, before 1.37.2-gke.1325000.** GKE still serves both APIs, with the same risk to unmoved sandboxes. Hold with the length-limited `no_upgrades` exclusion and move immediately.

**On 1.37.2-gke.1325000 or later.** `v1alpha1` has been removed, and without the move no sandbox starts. Follow the procedure for recovering the cluster. Don't start with the move.

The two version boundaries to remember are 1.36.3-gke.1767000, where GKE begins serving both APIs, and 1.37.2-gke.1325000, where it drops the older one.